**Q: Why did Anthropic keep Claude in Chrome as a pilot for a while instead of shipping it to everyone at once?**

Security testing was the stated reason. Anthropic first announced Claude in Chrome as a pilot the year before its August 2026 general availability, so that it could test the product while also strengthening its defenses against prompt injection. Prompt injection means malicious instructions hidden in websites, emails or documents that try to trick an AI agent into acting against the user's wishes, and an agent working in a browser is vulnerable to it. When Anthropic announced general availability on August 26, 2026, it said those defenses gave it the confidence to release Claude in Chrome generally.